Users of Elena's desktop research assistant often press Stop during a slow database query. Her app talks to some servers it launches locally and to others over the web, and she wants Stop to abandon the running request correctly in both cases.

In the Model Context Protocol (MCP), revision 2026-07-28, each transport binding defines how a client abandons an in-flight request, meaning one that has been sent and not yet answered. On stdio, the transport for client-launched subprocesses, the client sends a `notifications/cancelled` notification. On Streamable HTTP, the client closes the request's response stream.

Elena wires the Stop button to two actions chosen by transport: it sends `notifications/cancelled` to stdio servers and closes the response stream for Streamable HTTP servers. Only the signal differs, because the protocol-level cancellation rules are the same on every transport.